An administrator who wants to roll out managed settings for Claude Code, Anthropic's agentic coding tool, through Jamf, Iru (Kandji), Intune, or Group Policy does not have to begin from an empty file. Example templates exist for those tools, intended to be adapted to each organization's requirements before use, with the caveat that the community maintains them and they might be wrong or unsupported. They are kept in the anthropics/claude-code repository on GitHub, in the `examples/mdm` directory.